**Asked by a QA engineer:** Our test machines have big monitors. Before wiring up computer use with Claude Sonnet 5, I need two numbers: how large can the images go, and what size makes sense day to day?

**Answer:** The upper limit is 2576px / 3.75MP, and computer use on Claude Sonnet 5 works across resolutions up to that maximum. For everyday use, 1080p is a sensible place to begin. Anthropic's internal computer use testing found that sending images at 1080p gives a good balance of performance and cost. Having large monitors doesn't oblige you to send images at the ceiling. Start at 1080p, then test with your own workflows to find the settings that suit them best.